The switch date is the day a new key replaces the ECDSA signing key of the Access Transparency log (beta). Anthropic does three things on that one date. It starts signing with the new key. It publishes the release of the `axt-verify` verification tool that carries the key. It also reissues every organization's latest checkpoint, the signed commitment to the log's entries, under the new key, including for logs that have not grown.